Shipping production-grade AI agents, and then running them with confidence across an entire app stack, is the purpose that Datadog states for one of the products on the Claude Marketplace. That product is Datadog Agent Observability. The Marketplace files it under AI Observability and marks it "Powered by Claude". The promise of confidence across the stack is Datadog's own description of what the product offers.